**Checking a plugin before an API upload or delete**

Before a script uploads a version to a Claude Enterprise plugin or deletes it, the script should know whose marketplace holds the plugin and whether that marketplace syncs from Git. The Plugins API manages plugins in the organization's own marketplaces, with access governed by installation settings, but it refuses uploads and deletions for those synchronized from Git. These plugins carry an `owner.type` of `organization`, and the Python SDK lists them like this:

```python
client = anthropic.Anthropic()

plugins = client.organization.plugins.list(owner_type="organization", limit=20)
```